**Q: If my hook callback crashes, the action is blocked, right? I'm on the Python Agent SDK.**

Not by default. In the Claude Agent SDK for Python, a failed hook callback counts as no decision, which is the `"continue"` setting. Version 0.2.177 added the `on_failure` option to `HookMatcher` so you can choose. Setting `on_failure="block"` blocks the action in three situations: the callback raises, it returns `None`, or it returns a value that the CLI rejects.

The option depends on the CLI as well as the SDK. You need a CLI version that supports it, and connecting to an older CLI with `on_failure="block"` raises `CLIConnectionError`.